The IT lead at a regional theater chain wants Claude to write show blurbs, and asks a basic question first: if the team reaches Claude through Google, who actually runs the service, and what has to exist before anyone writes code?

With Claude Models on Google Cloud (Google managed), Google is the operator. Google runs it as part of Google Cloud's Agent Platform. It is one of two offerings for Claude on Google Cloud, so the team should be clear about which one it is setting up.

The starting requirement is a Google Cloud project that can use Agent Platform. Google Cloud's "Anthropic Claude models on Agent Platform" page has the setup steps. Once the project is ready and the calling identity has its permission and credentials, the theater's developers can call Claude with the Anthropic SDK or cURL.